Rosa is learning to program and rarely remembers slash commands. After Claude Code builds a contact form for her, she wants an independent check and would rather just say so.

She can ask in everyday language:

```
Review the changes you just made. Report problems; don't fix anything yet.
```

From a request like this, Claude can start the same review as the `/code-review` command, which examines the change in a clean context with none of the session's history and reports its findings.

Rosa should watch what happens next, because the plain request doesn't always start a review. If Claude answers inline, the opinion comes from the session that wrote the form. In that case she runs the command herself:

```
/code-review
```